**`"id": response1.container.id` for a revenue question**

`"id": response1.container.id` points a second Claude Messages API request at the container where an Agent Skill already worked. The container ID carries execution state between messages. After the `xlsx` Skill builds a sales dataset in `response1`, this Python request asks about it, repeating the Skill list and the code execution tool:

```python
response2 = client.messages.create(
    model="claude-opus-5-6",
    max_tokens=4096,
    container={
        "id": response1.container.id,
        "skills": [{"type": "anthropic", "skill_id": "xlsx", "version": "latest"}],
    },
    messages=messages,  # ends with "What was the total revenue?"
    tools=[{"type": "code_execution_20250825", "name": "code_execution"}],
)
```